**My understanding is that the Claude for Legal privacy plugin is only meant for privacy lawyers. Is that right?**

That's too narrow. The `privacy-legal` plugin is meant for four roles, each with its own primary workflows:

- **Privacy counsel** use it for data processing agreement (DPA) review, sign-off on privacy impact assessments (PIAs), and regulatory gap analysis.
- **Privacy program managers** use it for handling data subject access requests (DSARs), PIA intake and vendor privacy review.
- **Product counsel** use it to generate PIAs for launches.
- **Support or CS staff** use it for the first-line response to a DSAR, with escalation.

Whoever runs it, the plugin's README says the output is a draft for attorney review.